**The `env` option for API timeouts in the TypeScript Agent SDK**

The `env` option of `query()` in the TypeScript Agent SDK (`@anthropic-ai/claude-agent-sdk`) passes environment variables to the Claude Code CLI subprocess. That subprocess reads several variables that govern API timeouts and stall detection, so `env` is where those limits are configured. Values are strings, even when they hold numbers:

```typescript
import { query } from "@anthropic-ai/claude-agent-sdk";

const result = query({
  prompt: "Analyze this code",
  options: {
    env: {
      ...process.env,
      API_TIMEOUT_MS: "120000",
      CLAUDE_CODE_MAX_RETRIES: "2",
      CLAUDE_ASYNC_AGENT_STALL_TIMEOUT_MS: "120000",
    },
  },
});
```